A `SessionStart` hook that prints `AGENTS.md` was one way to get that file's instructions into Claude Code before it read `AGENTS.md` on its own. Once Claude reads the file directly, which requires v2.1.277 or later, the hook should be removed. Left in place, it adds a second copy of the `AGENTS.md` content to Claude's context.